The Blackbaud plugin is an entry in the Claude marketplace on claude.com, where its one-line description reads "Search, explore, and query Blackbaud data." Its listing says the plugin lets a user query, explore and combine Blackbaud data directly from Claude. The data in question is the user's nonprofit data, and the listing page carries an "Add to Claude" link.